A property-management company wants its Claude Managed Agents assistant to look up work orders through code on the company's own server. The developer assumes that the agent has to call in from outside, so he starts planning a public URL, firewall rules and request authentication.

None of that is needed, because handling a custom tool host-side exposes no public endpoint. The orchestrator, his process that reads the session's events, already holds an SSE stream open with the company's Anthropic API key. When the agent calls the tool, the `agent.custom_tool_use` event arrives over that existing stream. After the lookup runs, the `user.custom_tool_result` event goes back through `events.send()` under the same key; in the TypeScript SDK the call is `client.beta.sessions.events.send()`.

The orchestrator acts as a client in both directions, never as a server, so nothing unauthenticated is listening on his machine.